**Q: I want usage analytics off in our third-party Claude Desktop deployment. Which key does it, and are there side effects for Claude Code?**

Use `disableNonessentialTelemetry`, labeled "Block nonessential telemetry" (boolean, default `false`, since version 1.2581.0). In Claude Desktop on 3P (third-party deployments) it blocks product-usage analytics from both the app and Claude Code. Those analytics contain no message content.

There are side effects. Turning the key on also stops Claude Code's error reports, Claude Code's plugin auto-updates unless its settings allow them, and other nonessential requests to Anthropic. The key applies only while the app runs in third-party mode, which a user can leave by choosing Claude.ai at sign-in; see the `deploymentMode` key to prevent that.